A developer building a recipe-localization tool is writing the shell script that starts a container for each agent job. She wants to name output folders after the session and is about to write extra code to look up its ID. She also notices that a base URL variable is empty inside her script.

In the spawn script setup for self-hosted Claude Managed Agents (beta), the poller started with `ant beta:worker poll --on-work ./spawn.sh` supplies the IDs. It sets four variables for the script:

- `ANTHROPIC_WORK_ID`
- `ANTHROPIC_ENVIRONMENT_ID`
- `ANTHROPIC_SESSION_ID`
- `ANTHROPIC_ENVIRONMENT_KEY`

No lookup is needed, and this line works as written:

```bash
mkdir -p "/host/outputs/$ANTHROPIC_SESSION_ID"
```

`ANTHROPIC_BASE_URL` isn't among the four. The script sees it only when she has set it on the host where the poller runs. The environment key, although visible to the script, should stay on the host and out of the sandbox.